A beekeeper opens the website of a hive inspection log, faces an email and password form, and realizes she never chose a password. Her account came into being weeks earlier, when she added the product's connector in Claude and picked **Continue with Claude**.

This gap is part of signing in with Claude, a beta service on Claude Platform whose endpoints, parameters and behavior can change. People who sign up with Claude have no password with the product. The fix is a Claude sign-in button on the login page, placed next to the other options, so that these people have a way in when they come back. The developer of the hive log has a second job as well: planning for people who lose access to Claude.